**Q: I searched the Claude model migration guides for help moving off `files-api-2025-04-14` and found nothing. Am I looking in the wrong place?**

Yes. The migration steps for integrations that use `files-api-2025-04-14` are on the Files API page, the same page that documents upload, download, expiration and referencing files in messages. Claude docs URLs ending in `.md` return Markdown, so you can pull it up in a terminal:

```bash
curl https://platform.claude.com/docs/en/build-with-claude/files.md
```

Find the part about migrating from `files-api-2025-04-14`, search your codebase for that string to see which code is involved, and follow the documented steps for each place it appears.